In a Terraform `removed` block for a Claude Tag channel, `from` says which resource to release and `lifecycle` holds `destroy = false`, which keeps the Slack channel in Claude Tag. The block is written in place of the channel's resource block, and nothing changes until the next `terraform apply`.

```hcl
removed {
  from = anthropic_beta_claude_tag_slack_channel.incidents

  lifecycle {
    destroy = false
  }
}
```

Here `anthropic_beta_claude_tag_slack_channel.incidents` is the resource address. Anthropic's provider manages the channel through the Claude Tag API, a beta offered only to Claude Enterprise organizations.